Saving only the status text that an app displayed would keep a summary, not the complete note that Claude Opus 5.5 wrote between two tool calls. What returns the complete note to Claude on the next Messages API request is the thinking block that carried the text. So the agent loop puts the response into `messages` whole, with its thinking blocks included. The blocks in question are progress updates, which the beta setting `thinking.display` with `"updates"` fills with readable text.